On its second-to-last allowed turn, a flaky-test investigator built on the Claude API has just run three tools at once, and three tool results are about to go back. The developer has a sentence ready, telling the model its next call is the last before the call cap, but isn't sure where to put it.

The last-call warning is placed the same way as an elapsed-time clock. One option is a new message, which for the clock is the preferred form: a mid-conversation system message where the model accepts one. The other is the in-message form, where the warning goes at the end of each of that turn's tool results, so all three carry it. Earlier content stays untouched so the cached prefix still matches.

The target model's migration notes come first, since some models read harness text inside or straight after a tool result as a possible prompt injection.